`/competitive-brief` is the command in the Marketing plugin for Claude that researches competitors. From that research it generates a comparison of positioning and messaging, which includes content gaps, opportunities and threats. The plugin's listing gives building sales battlecards as one intended use of the command and finding positioning gaps as another.